**Four Anti-Patterns in Managed Agents Webhook Handlers**

A webhook handler for Claude Managed Agents receives a signed POST whose `data.type` says what changed. These mistakes raise no obvious error, which makes them easy to ship.

**One shared enum for stream and webhook events.** The names resemble each other but belong to separate namespaces. The SSE (server-sent events) stream has `session.status_idle` and `span.outcome_evaluation_end`; webhooks have `session.status_idled` and `session.outcome_evaluation_ended`. A webhook branch that compares against the SSE constant will not match. *Instead:* keep a distinct set of constants for webhook types.

**Looking for `stop_reason` on the retrieved session.** After finding no such field in the webhook body, developers often try the session object, which lacks it too. *Instead:* list the session's events and read `stop_reason` from the latest `session.status_idle` event. That name is correct here, because it refers to a session event and not to a webhook type.

**A state machine advanced by arrivals.** Code that requires archive before delete, or evaluation before idle, breaks when deliveries come in another sequence. A `.deleted` can show up ahead of the same resource's `.archived`, and `session.status_idled` ahead of `session.outcome_evaluation_ended`. *Instead:* fetch the resource and let its current state decide. A `.deleted` event leaves no object to fetch, so treat that event as final.

**A placeholder branch for `memory_store.updated`.** That type was left out on purpose, so the branch is dead code. Memory stores emit `memory_store.created`, `memory_store.archived` and `memory_store.deleted`. *Instead:* poll the memory-versions endpoints when changes to individual memories matter.